Priya, a backend developer on a MacBook, is two hours into a refactoring conversation in Claude Code when the footer tells her an update has installed. She wants the new version, but she doesn't want to quit, relaunch and hunt for the conversation she was in.

The `/restart` command handles both halves. It restarts Claude Code and resumes the same session, and that restart applies the installed update. The time to run it is when the footer offers it after an update installs. The alias `/update` does the same thing.

```
/restart
```

Three conditions apply. Priya needs Claude Code v2.1.288 or later, a Pro, Max, or Ultra plan, and a native install on macOS or Linux. Her colleague who runs Claude Code under WSL doesn't meet the platform requirement, because WSL is excluded.